Viktor keeps a frontend project and a backend project in separate folders. With the frontend open, he looks for yesterday's conversation about a database index and finds nothing. A conversation he began on claude.ai isn't in front of him either.

In the Claude Code VS Code extension, each conversation is saved as a session. Both places that list sessions show only those for the folder currently open: **Session history**, opened with the button at the top of the chat panel, and the sessions list, opened with the Claude icon in the Activity Bar. To see the database conversation, Viktor opens the backend folder, where he started it. For the session he started on claude.ai, he looks in the **Cloud** tab of either list; before v2.1.333, that tab was the **Web** tab.